**A short glossary of session terms in Claude Managed Agents**

These entries apply to Claude Managed Agents, a beta feature that uses the header `managed-agents-2026-04-01`. A session is one agent instance running inside an environment.

**Event.** An item sent to a session, such as a `user.message`. Events cause execution, while the session is a state machine that records progress. The first task arrives either as a user event sent after creation or inside the create request's `initial_events` array.

**List cost.** The unit in which a session budget is measured. The platform values everything that the session consumes at public list rates, keeps a running total, and compares that total with the budget's `max_list_cost`. The `amount` inside `max_list_cost` is a string of US cents, so `"500"` means $5.

**Cap enforcement.** The budget is a hard ceiling, and the check happens in the gaps between model requests. A request that pushes the total over the line is allowed to complete, which can leave the final list cost a fraction higher than the cap.

**`budget_reached`.** The stop reason of a session whose list cost has hit `max_list_cost`. Such a session makes no further model requests; it pauses and becomes idle.

**Vault.** A store of OAuth credentials for MCP tools that require authentication. A session points to a vault through `vault_ids` at creation, and Anthropic then handles refreshing the tokens for the developer.

**Async tools.** A session option under which the agent carries on with its work and answers messages while tool calls are in progress. The client answers tool calls differently once the option is on.